Anthropic's incident response agent was built on Claude more than a year before Deputy CISO Jason Clinton wrote his CISO guide to agentic AI. Clinton describes incident response as tedious, documentation-heavy and fast-moving, but says most of it can be automated with the right context about the production environment codebase. The agent was given three tools: read-only access to production logs, which contain no PII (personally identifiable information); access to Slack, to open the incident channel and run the process; and the ability to draft a Google Doc postmortem after the incident was resolved.